Where is the funnel's biggest drop-off between leads in, qualified, opportunities and won? How does each campaign's spend compare with its attributed revenue and cost per lead? Which three products lead and which three trail, by revenue and by growth rate? How does channel revenue compare with last period and, if available, a year earlier? What do review scores, themes, disputes and churn signals say? These are the five views of growth-pulse in Anthropic's Small Business plugin. Statuses follow `reference/thresholds.md`, and an empty view never silently vanishes: it shows "n/a" and is listed in the appendix.